"Which actual data is behind 'net revenue'?" a product manager asks after seeing the phrase on a slide. He knows the wording that the business uses, but he doesn't know where the stored data for it lives.

Collibra's MCP server is described as bridging that gap. Offered as a plugin in the Claude marketplace, it connects AI assistants to an organization's enterprise data intelligence platform, and the listing says that users can trace business terms back to their underlying physical data. A business term is a named concept such as "net revenue," and physical data is the stored data beneath it. The tool list includes `get_business_term_data` and `get_measure_data`. The trace runs in the direction that he needs, starting from the term he already has and leading to the data under it.